The Video SDK 5-Minute Preflight Runbook is the file `skills/video-sdk/RUNBOOK.md` inside the partner-built Zoom plugin in Anthropic's `knowledge-work-plugins` GitHub repository. It is meant to be used before deep debugging, and it says that it catches the most common Zoom Video SDK failures fast. The runbook describes its own status as an operational convention that is recommended. It is not a required skill file, because the standard entrypoint for an agent skill is `SKILL.md`.